# The shapes of setting values in Compliance API settings activities

The Compliance API endpoint `GET /v1/compliance/activities` lists compliance activities for the authenticated tenant. One kind of entry in its `data` array, the `ClaudeOrganizationSettingsUpdated` activity, describes changes to an organization's settings. Its `updates` array holds one object for each setting that changed. Every such object has three optional fields: `type`, which names the setting and defaults to that setting's identifier, and `current_value` and `previous_value`, both of which can be null.

The field names stay the same from setting to setting, but the kind of value does not. Four shapes illustrate the range.

**Booleans.** The frontier services data use setting is a typical case. Its update has the `type` `"frontier_services_data_use_enabled"`, and each value is a boolean or null.

**A fixed set of strings.** The Claude.ai organization skill publish policy is reported as `"claude_ai_skill_publish_policy"`. Its values are `"off"`, `"open"`, `"review"`, `"unspecified"` or null. Here `current_value` is the policy immediately after the change and `previous_value` is the policy immediately before it.

**Strings without a fixed list.** Two Claude Code defaults work this way: `"claude_code_default_worker_environment_id"` for the default worker environment and `"claude_code_default_worker_pool_id"` for the default worker pool. Each value is a string or null.

**Maps.** The organization banner setting (`"organization_banner_settings"`) and the Claude in Slack setting (`"claude_in_slack_settings"`) carry values typed `map[unknown]` or null, so they are neither booleans nor strings.

A program that reads these activities therefore looks at `type` first and uses it to decide how to interpret the two values.